**Q: New to MCP here. Could someone show me the smallest valid piece of text content? I keep padding mine with extra fields in case they're needed.**

You can drop the padding. Under the Model Context Protocol (MCP) schema version 2026-07-28, a minimal `TextContent` object, the type for text provided to or from an LLM, has just two keys:

```json
{
  "type": "text",
  "text": "Tool result text"
}
```

The `type` value is always the string `"text"`, and `text` holds the message itself, here "Tool result text". The only other fields that `TextContent` defines are `annotations` and `_meta`, and both are optional, so an object without them is still valid.